**Q: I always figured serious Claude deployments use two models, so I was going to start there. Reasonable?**

Start with one, because most workloads never need the second. The recommended sequence has three steps.

1. Sweep effort on the model you already run, meaning you test it at different effort levels and record score and spend at each. Most workloads end here.
2. If the sweep still shows a quality gap, price the stronger model running alone at low effort.
3. Only then consider a pairing, such as an advisor (a small model escalating to a frontier model) or an orchestrator (a frontier model delegating bulk work).

The bar for step 3 is high. The pairing has to beat the single model's whole curve of score against spend, not merely one point on it.